**Briefing for a finance analyst: using Claude Code Analytics API figures in a budget review**

An engineer with Admin API credentials can export your organization's Claude Code numbers from the Claude Code Analytics API. This briefing explains what to ask for and how far to rely on it.

**Confirm the platform first.** The API is offered on the Claude API. A business unit that runs on Claude Platform on AWS does not use it; its Claude Code usage is on the **Usage** page in the Claude Console.

**The spending side.** Token usage is broken down by Claude model, and so is cost. The cost values are estimates, and your spreadsheet should label them that way.

**The output side.** To set against that spend, the export counts sessions, lines of code added and removed, commits, and pull requests created using Claude Code. It also gives acceptance and rejection rates for four tools: Edit, MultiEdit, Write and NotebookEdit.

**Timing.** Metrics can arrive up to 1 hour late, a delay that exists to keep results consistent. An export taken at 10:00 may not yet reflect work done at 09:30, so leave at least that hour between the period you care about and the export.

**Where the figures fit.** Cost analysis is one of several intended uses of this API, all aimed at monitoring, analyzing and optimizing Claude Code adoption. Engineering can draw on the same data for developer productivity analysis and tool usage metrics. Executives and management teams can receive it as custom dashboards and reports. When a department asks to expand Claude Code to more developers, these metrics can supply the internal justification that you will be asked to evaluate.